**What do I get back when the Zoom Video SDK on Windows hands me raw audio?**

You get an `AudioRawData` object. The Windows API reference for the Zoom Video SDK, included in the partner-built Zoom plugin in the anthropics/knowledge-work-plugins repository, defines five getters on it:

```cpp
class AudioRawData {
public:
    virtual char* GetBuffer() = 0;           // PCM 16-bit buffer
    virtual unsigned int GetBufferLen() = 0; // Buffer length in bytes
    virtual unsigned int GetSampleRate() = 0;// Sample rate (Hz)
    virtual unsigned int GetChannelNum() = 0;// Channels (1=mono, 2=stereo)
    virtual unsigned long long GetTimeStamp() = 0;
};
```

`GetBuffer()` points to 16-bit PCM samples, and `GetBufferLen()` gives that buffer's size in bytes. `GetSampleRate()` reports the rate in Hz. `GetChannelNum()` returns 1 for mono and 2 for stereo. `GetTimeStamp()` returns a timestamp as an `unsigned long long`.